**Privacy and permissions in Claude's Google Workspace connectors**

Claude's Google Workspace connectors link a person's Gmail, Google Calendar, and Google Drive to Claude on the web and Claude Desktop. Four rules describe how they treat data and permissions.

*Model training.* Anthropic does not use Gmail, Drive, or Calendar connector data to train its models. One exception applies to consumer products such as Claude Free, Pro, Max, and Ultra, including Claude Code used with those accounts. When such a user has chosen to let chats and coding sessions be used for model training, two kinds of content may be used to improve the models: text the user copies and pastes from Gmail, Drive, or Calendar, and Claude's responses that include specific information from these connectors.

*Encryption.* Connector data is encrypted both at rest and in transit.

*Claude Meetings.* Claude Meetings, a beta feature, also draws on the Google Calendar connection. Its handling differs from the rules described for the connectors, so a user should not assume those rules carry over to it unchanged.

*Permission to send email.* While a user authenticates, Google's OAuth consent screen mentions email sending permissions. That reflects a real capability: Claude can send, reply to, and forward Gmail messages. Outside Auto mode (the mode in which Claude's actions can run without asking), the default is that Claude does so only after the user explicitly approves each action. On Team and Enterprise plans, owners determine whether members may let these email actions run without a prompt each time.